`last_block.type == "tool_use"` is the test that tells Python SDK code a Claude Messages API response ran out of tokens in the middle of a tool call. Resend the same `messages` and `tools` with more room:

```python
if response.stop_reason == "max_tokens":
    last_block = response.content[-1]
    if last_block.type == "tool_use":
        response = client.messages.create(
            model="claude-opus-5-6",
            max_tokens=4096,
            messages=messages,
            tools=tools,
        )
```

The check suits requests without strict tools. With strict tools, the response can omit the cut-off call, so raise the limit and retry after every `max_tokens` stop. Resumable Messages (beta) has its own steps.